**Where do I get credentials for the Rust MCP chatbot client, and how do I avoid committing them by accident?**

The Rust Model Context Protocol (MCP) client tutorial (docs version 2026-07-28) needs an Anthropic API key, which you obtain from the Claude Console. Write it to a `.env` file in the project under the name `ANTHROPIC_API_KEY`, substituting your real key for the placeholder:

```bash
echo "ANTHROPIC_API_KEY=your-api-key-goes-here" > .env
```

To keep that file out of Git, append it to your ignore list:

```bash
echo ".env" >> .gitignore
```

Note the difference in operators: the first command uses `>` to create `.env`, and the second uses `>>` to add a line to `.gitignore`. Keep your `ANTHROPIC_API_KEY` secure.